**Q: What exactly happens when Publishing is "Open" in a Claude organization? Is it truly instant and unreviewed for everybody?**

Mostly. With **Publishing** set to "Open" in the "Policy" tab of Organization settings > Plugins & skills, skills and plugins that users submit go into the organization library without review, and everyone in the organization can install them. The submitter can't choose a different offering.

Enterprise plans have two exceptions. If Skill and plugin security scanning is on, a new item isn't listed for others until it passes the scan, which usually takes a few minutes. Users whose custom role doesn't allow publishing to the whole organization also still go through review.